**Why one comparison isn't enough to judge XML tags**

Claude's replies vary, which limits what you can learn by sending a prompt once with XML tags (labels in angle brackets that identify each part) and once without. Treat that first comparison as a beginning. For a Claude Platform prompt that you want to test many times, define the goals its replies should meet and measure the replies against them. A test of that kind is called an eval.